**Starting Managed Agents sessions from a webhook on a hosting provider**

A freelance developer already deploys his projects on Modal and wants agent sessions to start there when a run begins. The self-hosted sandbox demos in anthropics/claude-quickstarts include five webhook-started providers: `cloudflare-containers/`, `cloudflare-worker/`, `daytona/`, `modal/` and `vercel/`.

All five share one agent and one environment. Both are declared in `webhook-demo/`, and he creates them with the `ant` CLI from inside that directory:

```sh
ant apply --yes .
```

After that, the README in `modal/` is his runbook, as each provider's README is for that provider. It takes him through setup, deployment, registering the `session.status_run_started` webhook in the Console, and testing.

Two secrets are involved, the environment key and the webhook secret. Both belong in the provider's own secret store, and neither should ever be written to a file in the repository.